**Working out what a credential update touched**

*Q: Got an update event for a Claude Code agent proxy credential with no hosts listed. Were the allowed hosts wiped? How do I see what changed?*

A missing list doesn't mean they were wiped. In the `ccr_agent_proxy_credential_updated` activity (Compliance API, `GET /v1/compliance/activities`), `host_constraint`, the host name patterns the credential may be sent to after the update, is populated only when the update changed them. It holds at most 100 entries, and `host_constraint_truncated` flags a larger configured set.

The optional `updated_fields` array names the settings included in the update: "display_name", "host_constraint". The `display_name` field gives the credential's name after the update, not the earlier one.